"Can the laptop just fetch the mail itself, with no hosted service in the middle?" An IT lead at a furniture manufacturer asks this while planning to let Claude read Outlook and OneDrive. Her company deploys Claude Desktop on third-party inference.

The local Microsoft 365 connector works that way. It is built into the desktop app and runs on each user's device, so Claude Desktop calls Microsoft 365 directly. All Microsoft 365 traffic stays between the device and Microsoft, and no Microsoft 365 data or tokens pass through Anthropic's infrastructure. The alternative, the remote connector hosted by Anthropic, sends that traffic through Anthropic's infrastructure.

Choosing the local connector does not keep the content on the device, however. An email or document that Claude reads becomes part of the conversation, which goes to the company's inference provider.